**Q: Code review question: a teammate's async-tools client for Claude Managed Agents starts a thread on every `agent.custom_tool_use` event and never looks at permissions. Should I approve it?**

That depends on the tools it serves. A client that runs a custom tool as soon as its `agent.custom_tool_use` event arrives, without checking each call's permission outcome, should be used only with tools on `always_allow`.

In Claude Managed Agents (beta, header `managed-agents-2026-04-01`), `always_allow` is the default for a custom tool created through the API. If your teammate defined the tool in a Python `client.beta.agents.create(...)` call and left that default alone, the pattern is acceptable. If any tool the client runs has been moved off `always_allow`, don't use this client for it as written, since it would start the work without looking at the call's permission outcome.